**We're still wired to Claude Haiku 3.5. Could we buy time by pointing the same code at Amazon Bedrock instead of the Claude API?**

No. Claude Haiku 3.5 is retired on Amazon Bedrock as well as on the Claude API and Claude Models on Google Cloud (Google managed). Claude Haiku 3 is retired on the same three platforms.

Moving Messages API code from either model to Claude Haiku 5.5 takes two passes. Begin with every change that applies to Claude Haiku 4.5 code, such as recounting tokens, configuring adaptive thinking, removing sampling parameters, and replacing assistant prefill (a final assistant turn for the model to continue). Then make the changes specific to the older models: model ID, code execution and text editor tool versions, stop reasons, trailing newlines in tool parameters, and prompts.